**Writing two catalogs for one Claude Code plugin**

To serve one plugin on two tracks, a Claude Code maintainer writes two `marketplace.json` files that differ in only two values: the marketplace `name` and the entry's `ref`. The early-access catalog points at `latest`:

```json
{
  "name": "latest-tools",
  "owner": { "name": "Your Org" },
  "plugins": [
    { "name": "code-formatter", "source": { "source": "github", "repo": "your-org/code-formatter", "ref": "latest" } }
  ]
}
```

Swapping in `"ref": "stable"` and `"name": "stable-tools"` produces the stable channel's catalog.